**Q: How does the discover-brand skill in the Brand Voice plugin turn its individual ratings into one number for each document or transcript?**

Tribe AI's Brand Voice plugin for Claude Cowork does it in two steps. First, the discover-brand skill combines the five factor scores in a weighted sum:

```
final_score = (recency × 0.30) + (explicitness × 0.25) + (authority × 0.20)
            + (specificity × 0.15) + (consistency × 0.10)
```

It then multiplies that result by the trust weight of the item's category, such as AUTHORITATIVE for official brand documentation or CONVERSATIONAL for call transcripts:

```
ranked_score = final_score × category_trust_weight
```

Recency has the largest share of the sum at 0.30 and consistency the smallest at 0.10. Because the trust weight is a multiplier, two items with identical factor scores can end up with different ranked scores.